During a cleanup, a developer at an online bookshop considers renaming the Python function `get_order_status` to `check_order`. The shop's agent uses it to tell readers where their parcels are, and she wonders whether anything else depends on the name.

Something does. A custom tool on a Claude Managed Agents (beta) self-hosted sandbox has two halves, a declaration on the agent and an implementation registered with the worker, and the name joins them. The `custom` entry in the agent's `tools` contains:

```json
"name": "get_order_status"
```

It pairs with this function from the Python SDK worker:

```python
from anthropic import beta_async_tool

@beta_async_tool
async def get_order_status(order_id: str) -> str:
    """Look up an order in the internal fulfillment system by order ID."""
    return f"Order {order_id}: shipped"
```

If she renames one half, she must rename the other to match. The worker answers only tools registered with it, and a declared tool that nothing serves pauses the session with a `requires_action` stop reason.